"Do I need a separate step for the backups?" asks a developer at a ski-resort booking company. Her organization has added its own encryption key to Claude Enterprise, and she is drawing a diagram of where staff conversations and uploaded trail maps end up.

Customer-managed encryption keys (CMEK), which encrypt data with the organization's key rather than Anthropic's, already reach those copies, because backups and snapshots inherit the key. On Claude Enterprise the key encrypts chat content, including skills and plugins, along with chat attachments and project attachments. A map dropped into a conversation and a map added to a project are both covered.

Her diagram needs two exceptions, both for skills that connectors provide. Cached skill lists and saved skill approvals stay encrypted with Anthropic's key.